**The label key is absent on some records and `null` on others. Do those differ?**

Handle them identically. Whether Claude's Compliance API leaves out `purview_sensitivity_labels` or sets it to `null`, the meaning is that Anthropic recorded no answer about that file's Microsoft Purview sensitivity labels. It says nothing about whether the file is classified, and the file can still have a label.

Several causes lead there. The file may have been uploaded before labels were on, or it may have been added in one of the ways that record no answer. The organization may also be one that doesn't get labels, such as one with zero data retention or on a HIPAA-ready Enterprise plan. Store the state as "unknown." The feature is in beta for Claude Enterprise.